**Q: I found a RUNBOOK.md in the macOS Meeting SDK folder of the Zoom plugin. Is that the file the skill loads from, so it has to be there?**

No. The entrypoint of the `meeting-sdk/macos` skill is `SKILL.md`. The file you found is the Meeting SDK macOS 5-Minute Preflight Runbook, part of the partner-built Zoom plugin for Claude in the anthropics/knowledge-work-plugins GitHub repository, at `partner-built/zoom-plugin/skills/meeting-sdk/macos/RUNBOOK.md`. It describes itself as an operational convention that is recommended, not a required skill file. Its purpose is to be run through before deep debugging of a Zoom Meeting SDK integration on macOS. It covers the integration surface, credentials, lifecycle order, event handling and cleanup, then offers quick probes and a short decision tree.